**How to prepare for the valuation task in the initiating-coverage skill**

These steps follow the opening of Task 3 (Valuation Analysis) in initiating-coverage, a skill in the equity-research plugin of Anthropic's anthropics/financial-services repository.

1. **Confirm that Task 2 is done.** The valuation needs the financial model from Task 2 (Financial Modeling). Without it, the skill directs Claude to halt at once, tell the user that Task 2 comes first, and neither continue nor produce placeholder valuations.

2. **Run the input check.** Verify that the model exists, that its file path or location is known, and that its projected financials can be accessed. It must contain five years of projected free cash flow (FCF), revenue projections, EBITDA projections, terminal year metrics, and balance sheet data covering debt, cash and shares. A failed check means stopping and completing Task 2 before going on.

3. **Extract the projections for 2025E-2029E.** Pull revenue, EBITDA, EBIT, the tax rate, depreciation and amortization (D&A), capital expenditure (CapEx) and the change in net working capital (NWC).

4. **Take unlevered FCF from the DCF Inputs tab** of the financial model. Each year is built as follows, where NOPAT is net operating profit after tax:

```
EBIT
× (1 - Tax Rate)
= NOPAT
+ D&A
- CapEx
- Chg in NWC
= Unlevered FCF
```

5. **Record the current balance sheet data.** That means total debt, cash and equivalents, net debt (debt minus cash) and diluted shares outstanding.

6. **Collect the scenario data.** For each of the bull, base and bear cases, note the revenue CAGR (compound annual growth rate) and the terminal margin.